**Branching off work that needs the conversation so far**

Sometimes a side task in Claude Code depends on what has already been discussed but should be handled apart from the main thread. Claude Code can duplicate the conversation so far and give that duplicate the separate job. The duplicate either works as a subagent that hands its result back to your conversation or carries on as its own session. This copy is called a fork.